A skill, in Claude, is a folder of instructions, scripts, and resources. Claude loads the folder when a task calls for it. In practice a skill packages a workflow so that Claude carries it out the same way every time. Because the team's conventions are already inside the skill, members don't have to explain them again in each new conversation.